**Q: So here's my situation: a call to my MCP tool came in without a required argument. I figured I'd set `resultType` to something like "error". Does that sound right?**

Keep `resultType` as `"complete"` and flag the failure with `isError`. The examples for Model Context Protocol (MCP) version 2026-07-28 report both invalid tool input and missing required arguments as an ordinary `CallToolResult`, the result of `tools/call`, with `isError: true` and a text block explaining the problem:

```json
{
  "resultType": "complete",
  "content": [
    {
      "type": "text",
      "text": "Invalid arguments for tool calculate: Missing required property 'expression'"
    }
  ],
  "isError": true
}
```

The invalid-input example has the same shape, with the text "Invalid departure date: must be in the future. Current date is 08/08/2025." Placing the message in the result lets the LLM see the error and self-correct.